**Logging what Claude says just ahead of a call**

A logger meant to record Claude's short comments before each tool call has two block types to read in a Claude API response. One is the `text` block, which can hold such a comment. The other is the `thinking` block, which some models use for it. Capturing only the first type can leave comments out of the log on those models. A comment delivered the second way is called a progress update.